A board member preparing for a strategy meeting wonders whether other large companies are interested in AI that completes office tasks on its own, or whether her own technology chief is unusual in raising it.

One report comes from Justin Spratt of Quantium, an AI and data analytics company headquartered in Australia that works with large enterprise clients. Speaking to Anthropic in a Claude Enterprise customer Q&A about Claude Cowork, which brings agentic capabilities to non-technical knowledge work, he said: "The demand for Cowork is enormous. Every CIO and CISO we talk to is asking about it." The claim is Spratt's own and covers the technology and security chiefs Quantium speaks with. In the same answer he said that rolling Cowork out well requires admins to set up roles for knowledge workers, and that Quantium was weighing Cowork's increased capability against its trust obligations.